A spreadsheet macro at a small insurance brokerage posts claim notes to the Claude Messages API as raw HTTP requests. There is no SDK in that environment, and nobody wants to write retry logic in macro code for the occasional declined note.

Server-side fallback, in beta, fits this setup because the retry on another model happens inside the same API call. The macro sends the `server-side-fallback-2026-07-01` beta header value with each request and adds one field to the body:

```json
{
  "model": "claude-opus-5-6",
  "max_tokens": 1024,
  "fallbacks": "default",
  "messages": [{ "role": "user", "content": "Summarize this claim note." }]
}
```

Plain HTTP callers and languages without an SDK are one good match. The feature also suits developers who want an answer from one request, who don't want to keep a fallback model list current, or who have tested a specific model and want it to take over.